While planning a deployment for a property-management company, systems administrator Inés asks two questions about the Claude Office add-in: can she stop it from running at all, and can she stop people from attaching files to a chat?

Both have slugs in `disabled_features`, the manifest's comma-separated list of locked features. `addin.access` is a kill switch that makes the add-in refuse to run. `file.upload` blocks attaching files to the conversation:

```bash
disabled_features='file.upload'
```

An entry in this list turns the feature off for everyone, which is seldom what is wanted for these two. `addin.access` almost always wants a document `resource`, which limits the rule to matching documents, and `file.upload` is usually scoped the same way. Inés sets that scoping through access policies, the manifest's `access_policies` key, which the claude-for-msft-365-install plugin's guided access-policies command helps build.